**Pairwise blind comparison in brief**

Pairwise blind comparison puts two candidate outputs for the same input in front of a judge model, which reads the input and both candidates and picks the better one. The candidates are typically the current system's output and a baseline's. A short rubric can guide the choice but is optional. In an eval for a Claude-powered app, this grader is the natural fit when the question is inherently comparative, as with a migration or a v1 versus v2 decision.